A bench, computational or clinical scientist in the life sciences who has never worked with AI and wants a structured, practical start can get one in roughly 3 hours. The material comes in 40 short lessons, none shorter than 2 minutes or longer than 7, and the majority ask the learner to try something directly in Claude. Anyone hoping for a completion badge should know that none is given. This program is AI Fluency for Scientists, a beta course on Claude Academy.